"Can't tell" is the status that a measured latency search on a Claude API workload assigns to a single change whose measurement is inconclusive. It applies in two cases: quality lies within the noise of the quality bar, or the seconds lie within the noise. The status does not by itself remove the change. Where the point estimate is favorable, the change remains in play and is tried in the combinations, the sets of changes switched on together in the next stage.